Claude for commerce has four vertical examples: retail, travel, telecom, and entertainment. Every one of them comes in two parts, a storefront for customers and a merchant portal for the people running the store. The data underneath both parts is fictional. These runnable examples belong to the open-source blueprint for building a shopping agent and a merchant agent on Claude.